`x-mcp-header` is the JSON Schema annotation from SEP-2243 (created 2026-02-04) that mirrors an MCP tool parameter into a custom HTTP header for `tools/call` requests on Streamable HTTP. Tool authors SHOULD limit it to parameters that provide clear infrastructure benefits. The SEP sets no cap on the number of custom headers, but servers, intermediaries and clients may impose their own limits on header count and size. As a Final proposal it records the accepted design, with authoritative requirements in the current MCP specification.